A hydrologist tries to attach a 620 MB sensor export that sits in her synced OneDrive folder. Claude Desktop, connected to Claude for Government, responds with **Couldn't attach** and the text "files from this location are limited to 400MB". She moves the file to an external drive, tries again, and gets the same result.

The limit depends on where the file is stored. The message appears when a file is larger than 400 MB and is either in OneDrive or on a drive other than the computer's main one. Her first attempt met the OneDrive condition, and her second met the other-drive condition.

To get past it, she copies the file to a folder on the computer's main drive that OneDrive doesn't sync, such as Downloads. She then attaches the file in Claude Desktop from that folder.